HIPAA readiness is one of two data handling items with a stated status for direct prompting of Claude, the other being zero data retention. For HIPAA, that status reads "Eligible". The requests it covers are those sent to `/v1/messages`, the endpoint of the Messages API on Claude Platform.